A lawyer who has already described their company in another claude-for-legal plugin should not have to repeat it when setting up ip-legal. Those answers live in a shared file, `~/.claude/plugins/config/claude-for-legal/company-profile.md`. When the file is found, Claude reads it and shows one line: "You're [name], [practice setting], at [company], [industry], operating in [jurisdictions]. Right? (Or say 'update' to change the shared profile.)" Only if the user confirms are the company questions dropped in favor of the plugin-specific ones. This check belongs to the `cold-start-interview` setup skill of the ip-legal plugin in anthropics/claude-for-legal.